Claude Academy educates learners on how to ethically disclose their AI use to colleagues, customers, and other stakeholders. This includes explicitly stating how AI was used in the production of documents, analyses, or media before sharing them with others. Anthropic places the topic under its principle that safe and effective AI use extends far beyond the interactions someone has with AI.